**Code review: detecting Claude-Agent traffic in a Python web server**

Claude-Agent traffic comes from browsers that Anthropic hosts and that a Claude agent drives at a user's direction. A pull request proposed this check for it:

```python
EXPECTED_UA = (
    "Mozilla/5.0 (X11; Linux x86_64) AppleWebKit/537.36 (KHTML, like Gecko; "
    "compatible; Claude-Agent/1.0) Chrome/154.0.0.0 Safari/537.36"
)

def is_claude_agent(user_agent):
    return user_agent == EXPECTED_UA
```

**Comment 1: the equality test is too strict.** The constant is a valid example of the User-Agent header that an Anthropic-hosted agentic browser sends, but it is only an example. Parts of the string other than the `Claude-Agent` token can change, and an exact comparison would then miss real traffic. Look for the token instead of the full string.

**Comment 2: the header proves nothing alone.** Any client can send a User-Agent header containing `Claude-Agent`. Before the server treats a request as genuine, it should confirm that the request originated from an IP address listed under Claude-Agent at https://claude.com/.well-known/sail.

**Comment 3: keep the addresses out of the code.** The author offered to paste today's addresses into a second constant. Those addresses may change over time, so Anthropic recommends updating rules automatically from the published file and advises against hardcoding them.

The revised version:

```python
def is_claude_agent(user_agent, client_ip, is_listed_ip):
    return "Claude-Agent" in user_agent and is_listed_ip(client_ip)
```

Here `is_listed_ip` is the site's own function. It answers from a copy of the Claude-Agent addresses that an automated job refreshes from https://claude.com/.well-known/sail. The function now returns true only when the token is present and the origin is a listed address.